**Emergency Addresses (Zoom Phone API)**

Emergency Addresses is a tag of five operations in the Zoom Phone API, as listed in `skills/rest-api/references/phone.md` of the partner-built Zoom plugin in the anthropics/knowledge-work-plugins repository. Two operations act on the collection: one lists addresses and one adds an address. The other three take an `emergencyAddressId` and get, update or delete a single address.

```
GET    /phone/emergency_addresses                       listEmergencyAddresses
POST   /phone/emergency_addresses                       addEmergencyAddress
GET    /phone/emergency_addresses/{emergencyAddressId}  getEmergencyAddress
PATCH  /phone/emergency_addresses/{emergencyAddressId}  updateEmergencyAddress
DELETE /phone/emergency_addresses/{emergencyAddressId}  deleteEmergencyAddress
```